Pairing the time-matters sentence with an elapsed-time clock (a marker like `[elapsed 252s]` on each Claude API request) trades quality for speed and cost; it is not a free win. Anthropic tested the pair on September 24, 2026 using DRACO, a benchmark of 100 deep research tasks. For a single Claude Opus 5.5 agent at `medium` effort, the typical task took 47% less time and cost 60% less, and average cost per task went from $1.13 USD to $0.44 USD. The score fell 4.1 points, with a 95% interval of 2.9 to 5.2 lower.